An IT administrator at a veterinary clinic chain, Ana, gets a request from a contractor: get everything ready on the Zoom side so that he can start building a calling feature. She asks what has to exist before any interface code is written.

Two stages come first in the Zoom Phone lifecycle laid out by the phone skill of the partner-built Zoom plugin for Claude, in Anthropic's knowledge-work-plugins repository. In Provision, the account has Zoom Phone, and SMS enablement is optional. In Authorize, an OAuth app is installed and scoped for the Phone operations that the integration requires. Ana confirms that the clinic's account has Zoom Phone, decides whether to enable SMS for texting pet owners, and makes sure that the OAuth app is installed with scopes covering the Phone operations the contractor will use.